**Retiring a superseded credential: which screen to open**

After replacements are live, the leftover credentials of a Claude Enterprise organization should be deleted, and two screens can do it. In claude.ai, go to **Organization settings**, choose **API**, and look for the **Keys** section; the direct address is https://claude.ai/admin-settings/api-access. Alternatively, open https://admin.claude.com/api-keys, the API keys page of admin.claude.com. Either one lets you delete an old Admin API key.